When the download of Anthropic's signing key for the beta Claude desktop app on Linux fails, or delivers something other than the key, the remedy begins with checking that `downloads.claude.ai` is reachable from the network. Next come a repeat of `sudo curl -fsSLo /usr/share/keyrings/claude-desktop-archive-keyring.asc https://downloads.claude.ai/claude-desktop/key.asc` and another run of the verification. The sign of this problem is `gpg --show-keys` on that key file answering with `no valid OpenPGP data found` or `No such file or directory`.